**`evaluated_at` as the marker of a first run**

`evaluated_at` from the first 200 that the Compliance API's Security posture endpoint returns for an organization defines your "first run" for that organization in the daily check. Save the value in a list of the organizations that return 200. Some linked organizations may never join that list: one that the endpoint does not serve answers with 404 on every run, and a 404 means the organization is not read on that run.